At an architecture practice, an analyst on a Mac asks Claude to run a task that installs a Python package. The Claude Desktop on 3P window reaches everything through the company proxy, yet the `pip` command inside the task goes out with no proxy at all.

Commands in a task run in the sandboxed shell, an isolated environment. On macOS the shell follows the OS proxy settings and evaluates a PAC (proxy auto-configuration) script itself, using its own downloaded copy. The practice hosts that script at a plain `http://` address, and macOS can refuse to download the shell's copy from such an address. The app is then proxied while the shell is not.

The administrator solves it by serving the PAC script over `https://`. The app's logs show the refusal as `PAC fetch from … refused: macOS requires https for this address (App Transport Security)`.